A platform engineer at a publishing company has validation logic ready that decides whether an agent may change a given file. What she lacks is the wiring: where the function goes, and what it must return to say yes or no.

The TypeScript Claude Agent SDK provides a `PreToolUse` hook, a function that intercepts a tool call before execution. Each entry under `PreToolUse` has a `matcher` string naming the tools, and a `hooks` array of async functions that resolve to a `HookJSONOutput`:

```typescript
hooks: {
  PreToolUse: [
    {
      matcher: "Write|Edit|MultiEdit",
      hooks: [
        async (input: any): Promise<HookJSONOutput> => {
          // Validation logic
          // Deny: return { decision: 'block', stopReason: '...', continue: false };
          return { continue: true };
        }
      ]
    }
  ]
}
```

Returning `{ continue: true }` allows the tool call. Returning `{ decision: 'block', stopReason: '...', continue: false }` denies it, with her own reason in place of the dots.